**Data retention for Claude Opus 5.6 in Claude Code on Amazon Bedrock**

Where an AWS region offers Claude Opus 5.6, Claude Code on Amazon Bedrock uses it as the default Opus model. Opus 5.6 is a Covered Model, and that status comes with a condition. The model runs only in an Amazon Bedrock data retention mode that keeps prompts and responses, unless Anthropic or AWS has confirmed that the account can use it with zero data retention.

For an account without that confirmation, the outcome depends on its current retention setting. Some accounts have already turned data retention on, for example to use Claude Fable. Their prompts and responses are retained from the point when Claude Code starts using Opus 5.6. An account with retention turned off gets a different result: Amazon Bedrock rejects its requests to Opus 5.6.

An organization has two paths. The first is to accept retention by turning on the mode named `aws_review`. It must be turned on in every AWS Region the organization uses, and in this mode AWS can review the prompts and responses. AWS GovCloud (US) does not follow this step, because separate guidance covers who can use the model there.

The second path is for an organization that needs zero data retention, and it has two required parts. The organization stays on Claude Opus 5.5 until its AWS or Anthropic account team confirms the account, and it pins Opus 5.5 for its users. The request to the account team should also ask for confirmation that zero data retention is in effect in the account for Opus 5.5 and for any other model the sessions use.